**Q: After an update, my TypeScript MCP client stopped compiling on `result.structuredContent?.temperature`. Did the type of that field change?**

A: Yes. SEP-2106, a Model Context Protocol (MCP) Standards Track proposal created 2026-01-06 and now Final, widened the type of `structuredContent`, the structured part of a tool result. The old definition allowed only an object with string keys, and the new one allows anything:

```typescript
// before SEP-2106
structuredContent?: { [key: string]: unknown };

// after SEP-2106
structuredContent?: unknown;
```

TypeScript forbids property access on `unknown` without a narrowing guard, so the change is source-breaking for typed consumers even though the wire format is backward compatible. Check that the value exists, is an object and isn't an array before you read `temperature` from it.